"Return null if the job posting names no salary" looks like a sufficient prompt instruction, but on Claude Sonnet 5.6 it isn't enough. If the schema for structured outputs or strict tool use still requires that value and the posting lacks it, the model can invent a salary or produce output that fails to match the schema. The fix belongs in the schema, which must allow `null` for the field, for instance through `anyOf` with a `{"type": "null"}` branch:

```json
{ "anyOf": [{ "type": "number" }, { "type": "null" }] }
```